**Supporting Linked billing customers**

Linked billing in Claude Platform OAuth shows an app's customers three things: the approval page, the spend caps, and the emails. A developer who knows all three is in a position to support those customers, since these are what the customers themselves see. Claude Platform OAuth is provided as a Beta Service. It can change during the beta, and it might not be suitable for production use.